On Enterprise plans, or when a `.tex` file from Claude opens with an **Edit** button, Claude Science displays the document's **Source** and, provided that Claude compiled one, its **PDF**. The PDF may be missing or may lag behind the source. For a file made in the cloud, a missing PDF calls for **Make PDF**, while an outdated PDF calls for **Recompile**.